**Keeping the last few turns verbatim in a restarted thread**

*Q: When my Claude message thread compacts, I don't want the latest exchanges reduced to a summary. Can the new thread hold them word for word?*

Yes. After threshold compaction (beta headers `message-threads-2026-08-12` and `compact-2026-01-12`), the create request for the new thread opens with an `assistant` message containing only the `compaction` block, which holds the summary. Add the recent turns after that message, and make the last message a `user` message.

On models with preserved thinking, leave the `thinking` and `redacted_thinking` blocks out of the turns that you add. If you add no turns, the thread starts from the summary alone. Compaction on threads is available on the Claude API, Claude Platform on AWS, and Claude in Microsoft Foundry.